# Async tools in Claude Managed Agents

A custom tool is one whose code runs in your own client: the agent asks for a call, your program does the work, and your program sends back the result. Some of that work is slow. Async tools, a feature of Claude Managed Agents, let the client run such a tool in the background and keep sending the agent messages while it runs.

Consider a release agent with a `deploy` tool. You ask it to deploy, then remember that the release note is due. With async tools, the same session can produce the draft while the deploy is still in progress, so you do not have to wait for the deploy to end.

Managed Agents, async tools included, is in beta. Its beta header is `managed-agents-2026-04-01`, and the Python SDK places its methods under `client.beta`: agents are handled through `client.beta.agents` and sessions through `client.beta.sessions`.

Three things must be in place before you write a client:

* the latest version of the SDK
* a credential that the SDK can find, such as a CLI sign-in
* an agent environment

The tool definition does not change. A custom tool is declared the usual way, with `"type": "custom"`, a `name`, a `description` and an `input_schema`. Async tools are turned on when the session for the agent is created, so an existing `deploy` definition can be reused as written.